**Q: I've got a few mods running in Claude Code and several panes open at once. What's the shortcut for flipping between them?**

Claude Code has two actions for this, but neither has a default key. `pane:next` shows the next open pane and `pane:previous` shows the previous one. Despite the `pane:` prefix, they apply in the `Global` context, and they work while more than one pane is open.

Run `/keybindings` to open `~/.claude/keybindings.json` and bind them in a `Global` block. The keys below are examples, so choose ones that suit you:

```json
{
  "bindings": [
    {
      "context": "Global",
      "bindings": {
        "meta+j": "pane:next",
        "meta+k": "pane:previous"
      }
    }
  ]
}
```

Claude Code detects the change and applies it without a restart.